`instanceof \Anthropic\Beta\Messages\BetaToolUseBlock` is the test that picks tool calls out of `$message->content` while looping over the Claude PHP SDK's beta tool runner. If no block passes, `$toolResults` stays empty. In that case the code skips `pushMessages()` and leaves the state untouched, which lets the loop exit.

```php
foreach ($runner as $message) {
    $toolResults = [];
    foreach ($message->content as $block) {
        if ($block instanceof \Anthropic\Beta\Messages\BetaToolUseBlock) {
            // build a tool_result array and add it to $toolResults
        }
    }
    if ($toolResults !== []) {
        $runner->pushMessages(
            ['role' => 'assistant', 'content' => $message->content],
            ['role' => 'user', 'content' => $toolResults],
        );
    }
}
```